A pharmacy's stock chatbot on Claude Haiku 5.5 must check shelf counts before answering, so its Java code insists on a function call every turn. On Claude Sonnet 5.6 the request fails with a 400 error:

```text
tool_choice: type "tool" and "any" are not supported for this model.
```

Claude Sonnet 5.6 doesn't support forced tool use. A `tool_choice` (`toolChoice` in Java and PHP, `ToolChoice` in C# and Go) of type `tool` or `any` is rejected, and the token counting endpoint rejects it as well.

The chatbot should send `{"type": "auto"}` and tell the model in the prompt when to use the stock tool. Under `auto`, the model may reply without calling the tool, so the code needs a path for that outcome. The same change applies to code from Claude Sonnet 5, Sonnet 4.6, Sonnet 4.5, Sonnet 4 and Haiku 4.5.